Tomás, senior counsel at a manufacturer, already has a folder of board memos and demand letters that show how his department writes, and he does not want to describe that style from memory. "Pillar 3 — House style" on the in-house path of the `/cold-start-interview` skill, in the litigation-legal plugin of Anthropic's claude-for-legal repository, begins there. Before any structured questions, Claude is told to ask for a house-style guide, a template board memo, a hold-notice template or exemplar demand letters, which Tomás can paste or point to by file path. The questions are walked only if he says no. At the end of the pillar comes an offer: "If you didn't upload a house-style guide or templates, want me to write your house-style rules up as a standalone style memo?"